How often should a marketing dashboard refresh? As often as decisions are made from it, which means real-time for paid and weekly for content. It should also stay within a single page or screen, with supporting detail moved to an appendix, and use one color scheme throughout: green for on track, yellow for at risk, red for off track. This guidance comes from the `/performance-report` skill in Anthropic's marketing plugin.